The `id` field of a `BetaOrganizationTunnelToken` object is a stable identifier for the current value of an MCP tunnel's connection token. It changes when the token is rotated. The object comes from Reveal Tunnel Token, `POST /v1/organizations/tunnels/{tunnel_id}/reveal_token`, a Claude Admin API endpoint that is deprecated and will be removed after a migration window. An example `id` begins with `ttkn_`:

```json
"id": "ttkn_bb97000eaec162831399ca9b6684a4fdf5be49ace5683057b017aab5c87e19e0"
```